Tomasz upgraded his team's build server so that it speaks the newest protocol version. He set `MCP_PROTOCOL_NEGOTIATION=auto` in his shell, yet Claude Code still connects the old way. His shell profile also contains a line copied months ago: `MCP_SDK_GENERATION=v1`.

That line explains the symptom. In Claude Code v2.1.323 or later, `MCP_SDK_GENERATION=v1` puts the v2 client runtime for the Model Context Protocol (MCP) into compatibility mode. There, every MCP server connects with the handshake from before protocol revision 2026-07-28, whatever value `MCP_PROTOCOL_NEGOTIATION` has. That variable normally controls whether Claude Code asks servers about the new revision. Tool calls also don't become MCP tasks in compatibility mode.

Tomasz should delete `MCP_SDK_GENERATION=v1` if his servers work without it. Removing it also ends the mode's weaker sign-in checks, under which credentials can cross the network unencrypted.